**Prefixed on the way out, unprefixed on the way in (Claude beta calls, C#)**

Because a beta call to the Claude API returns a `BetaMessage`, it is natural to expect a matching prefix on the request class. The Anthropic 13.1.0 C# package breaks that symmetry. What marks the request as beta is its namespace, `Anthropic.Models.Beta.Messages`, not its name, and the class handed to `client.Beta.Messages.Create` is simply called `MessageCreateParams`.

```csharp
using Anthropic.Models.Beta.Messages;

BetaMessage resp = await client.Beta.Messages.Create(new MessageCreateParams
{
    Model = "claude-opus-5-6",
    MaxTokens = 16000,
    Messages = messages,
});
```